**Generated setters and `nil` in the Anthropic Ruby SDK**

A generated setter on an SDK model poisons the field when it is given `nil`, and this holds even for a field declared `nil?: true`. The next typed read of that field raises. The repository's CLAUDE.md lists this among streaming assumptions that have bitten the accumulator, the code that builds a full message from stream events, and says it should copy delta fields only when they are present.